# Tier 6 and Tier 7 compared: the bottom of the Claude for Manufacturing access ladder

The `custom-connector` skill in Anthropic's Claude for Manufacturing plugin ranks seven ways of reaching a plant system's data in an access ladder. Claude works down the ladder in order and stops at the highest rung that works. The last two rungs sit next to each other but receive opposite verdicts.

| | Tier 6 | Tier 7 |
|---|---|---|
| Path | Screen-level automation (RPA) | Scheduled export contract |
| Verdict | Listed for completeness, recommended against | The floor that always works |
| Build cost | High | Low |
| Freshness | Varies | Export cadence |

**Tier 6** fails on any change to the user interface, any session timeout and anything protected by MFA, and vendors' terms of service frequently prohibit it. Claude is to use it only when two conditions both hold: the customer explicitly accepts the fragility, and the customer confirms that their agreement with the vendor permits it. Claude must also state plainly that the automation will break, and that no useful error will accompany the failure.

**Tier 7** is the path that the rest of the plugin already assumes. The skill reasons that a plant unable to offer an API can almost always offer a nightly CSV, because it already produces one to feed somebody's Excel report.

The price of Tier 7 is freshness. Data can be no newer than the export cadence allows, so everything the plugin reports is as of the last drop. The `daily-production-report` and `quote-build` skills are fine with that limit, while a live breakdown diagnosis is not. Claude is therefore told to say which skills degrade and by how much.